**Python's sample for Claude's two toolsets uses a `with` block. What's the TypeScript equivalent?**

A `try`/`finally` pair fills that role in the TypeScript SDK, where the browser and computer toolsets are in beta. `MyBrowser` and `MyDesktop` below are your driver classes, `urlPolicy` and `confirm` are your checks, and `messages` is your conversation array.

```typescript
const browser = new MyBrowser(backend, { urlPolicy });
const desktop = new MyDesktop(display, { confirm });
try {
  const runner = client.beta.messages.toolRunner({
    model: "claude-opus-5-6",
    max_tokens: 1024,
    tools: [browser, desktop],
    messages,
    stream: true,
    runToolsEagerly: true
  });
  for await (const stream of runner) {
    console.log(await stream.finalMessage());
  }
} finally {
  await Promise.all([browser.close(), desktop.close()]);
}
```

Each response arrives through `await stream.finalMessage()` inside the `for await` loop. `runToolsEagerly: true` lets a call start before the response ends, and the `finally` block closes both toolset instances.